**Showing the three OEE components separately**

The `daily-production-report` skill in Anthropic's Claude for Manufacturing plugin tells Claude never to report composite OEE alone. Availability, performance and quality, whose product is OEE, must always appear separately, and the skill treats this as a done-when condition and not a presentation preference. Its reasoning uses a 62% OEE: caused by availability, that figure is a maintenance problem, while the same 62% caused by quality is a completely different meeting with different people in it.